An agent that works with the web may need to run searches, read pages as clean markdown, fill in forms, pull structured data from sites, or drive a headless browser programmatically. One plugin in the Claude marketplace presents itself as covering all of these jobs: its listing says web search returns answers in milliseconds, any URL can be fetched as markdown, a browser agent handles navigation, forms and extraction, and a headless browser offers full programmatic control. That plugin, which its listing describes as a complete web toolkit for an agent, is TinyFish.